**What a linked bill covers and what it leaves out**

Budget season has arrived for Kenji, controller at a publishing house. His company has a spending commitment with Anthropic and some credits, and he needs to know which of these can pay for its use of Omni Analytics, an AI analytics platform powered by Claude.

Omni Analytics supports linked billing (beta), available when Anthropic bills a customer's Claude Platform organization directly and the customer links that organization in Omni Analytics. Anthropic then bills the Claude usage there, and the customer can use an existing Anthropic commitment or pay as you go. Two limits apply. Some credits can't be used, so Kenji shouldn't assume his will count. Any subscription that Omni Analytics charges is billed separately. His budget therefore has the Claude usage billed by Anthropic, which his commitment can pay for, and any Omni subscription as its own item.